**Stateful sessions and what that means for retention**

Nothing removes a session's transcript in Claude Managed Agents (beta) until you delete it, because a session is a stateful resource. Zero data retention (ZDR) eligibility is limited to self-hosted Managed Agents under Legacy ZDR, and no Managed Agents sub-feature is eligible for HIPAA. The endpoints covered by these terms are `/v1/sessions`, `/v1/environments` and `/v1/agents`. Attaching a hard dollar cap falls under the same terms, so session budgets are HIPAA-ineligible and, outside that self-hosted exception, ZDR-ineligible.